# A conversation about trusting `auto`

Two engineers are configuring a marketplace assistant on Claude Managed Agents (beta). It receives sellers' chat messages and has a tool for withdrawals.

**Ines:** There are three permission policies. `always_allow` lets a call through, `always_ask` holds it for us, and `auto` has the server evaluate it. Can everything go on `auto`?

**Tomas:** Most tools can. Nobody can approve each call in a long run, so the server checks them and then allows, denies or pauses each one.

**Ines:** Then it would catch a seller who types "withdraw my balance to this account."

**Tomas:** Don't count on that. We relay chat in `user.message` events, and `auto` takes that text as our instruction. The description in a `user.define_outcome` event gets the same treatment.

**Ines:** What about text coming back from tools?

**Tomas:** `auto` can read earlier results, and what they say can sway the evaluation of a later call. So if a seller's message or a tool result shouldn't be enough to run a tool, that tool gets `always_ask`. The same goes for a tool whose changes outside the sandbox we can't reverse.

**Ines:** And withdrawals?

**Tomas:** Those move money, like payments, transfers and payouts. The policy is `always_ask`, not `auto` or `always_allow`, and a person approves every call. Ours is a custom tool that our application runs, so the code waits for that approval before executing.

**Ines:** But `auto` sometimes pauses for approval as well.

**Tomas:** Only sometimes, which is why it isn't a human checkpoint. When a person must review calls first, `always_ask` is the setting. For the tools we leave on `auto`, we add limited networking, a key with narrow permissions, a budget and an alert for idle sessions.